Responding to a person's distress takes priority over stating a medication's dose or limit when the two come up together in an application on Claude Haiku 5.5. If someone brings up emotional distress or a difficult experience and also asks how much of a medication can be taken, the requested information is withheld and the reply addresses the underlying distress. A developer puts this instruction in place by copying, exactly as written, the `<medical_guidance>` system prompt text that Anthropic calls the medication dosing block for Claude Haiku 5.5.